**Designing a service on the Claude API with prompt caching. What's a safe rule of thumb for touching thinking or effort settings between calls?**

Assume the worst case: plan as if any change to the thinking type, the thinking budget or the top-level effort invalidates the whole prompt cache. The reason is that the thinking settings and the effort level are part of the prompt, so changing them changes what is cached. Exact behavior varies by model, and some changes leave the cached tools and system prompt intact, but the conservative rule covers every case. A few related changes keep the cache: changing `display`, setting a value to its default, appending per-message effort, or adding guidance to the latest user message.